A licensing manager is scanning rivals to a drug and notices that several very early programs share a single table row, while one candidate under European review has its own. The asset-comps skill in Anthropic's anthropics/life-sciences GitHub repository does this deliberately in its Main rivals table.

Two groups of competitors ranked Level 1 get one row per group, placed by the latest stage within the group. The first is same-target programs that haven't reached Phase 2. The second is programs confined to one country outside the US and EU, under review or in trials there only, and approved nowhere for the indication. Any program under FDA or EMA review, or in trials in the US or EU, keeps its own row and paragraph. A group row names every program with its company and stage, and the manager finds their cited figures in the Pipeline table.